**Q: How much of my authorization server's grant validation do the operator's tests cover for a self-hosted Claude Managed Agents deployment? I'd like to know what's left for me.**

They cover two checks. The operator's tests try your `agent_id` check, expecting `invalid_grant`, and your `scope` check, expecting `invalid_scope`. Everything else that you enforce on workload authorization grants goes untested, including the signature algorithm, `typ`, `aud`, `exp`, `jti`, and whether the agent can use the MCP server in `resource`. Confirm those in your configuration. One expectation is specific: a self-signed grant or a self-signed client assertion must fail, and it must fail on its signature.